**Content allowed in a mid-conversation system message in Managed Agents**

A system message placed mid-conversation in the Claude Managed Agents beta Sessions API can contain only text in its content blocks. Each block sets `type` to `"text"` and supplies a `text` string, which cannot be empty because its `minLength` is 1.

```json
{"type": "text", "text": "..."}
```

The object describing such a block is called `BetaManagedAgentsSystemContentBlock`.